**Q: We just turned on prompt caching for our Claude API app. I see it's billed at its own rates. Where are those written down?**

They're on the Claude Platform Pricing page, https://platform.claude.com/docs/en/about-claude/pricing. That page is the full price list, and prompt caching rates are part of it.

Look up the model you actually call, because the price of a cache read differs from model to model. On Claude Sonnet 5, a cache read is $0.20 per million tokens (MTok), a 5m cache write is $2.50 / MTok and a 1h cache write is $4 / MTok. Claude Sonnet 5.6 has the same $2 / MTok base input price, yet its cache reads cost 5% of that base, compared with 10% on Claude Sonnet 5.